The `list` methods for Workload Identity Federation resources in the Anthropic Python SDK show what an organization already has, including issuers, service accounts, and rules made with the Claude Console's **Connect workload** wizard. Resources from the wizard should be imported into infrastructure-as-code state, not created a second time. Listing requires an `org:admin` access token.

```python
client = anthropic.Anthropic()

for sa in client.organization.service_accounts.list(limit=20):
    print(f"{sa.id}: {sa.name}")

for issuer in client.organization.federation.issuers.list(limit=20):
    print(f"{issuer.id}: {issuer.name}")
```